# Design note: limits for a repo where Claude Code runs in auto mode

**Context.** Our developers use Claude Code in auto mode, the permission mode in which commands run without a prompt for each one. We need a few limits that hold regardless of mode.

**Why auto mode isn't the control.** Auto mode is a classifier model judging each action, and a judgment can be wrong. Its notion of risky is tunable, and an organization can disable it altogether. Our "never" rules therefore live in deny rules and hooks.

**Permission rules.** These govern what Claude can run, read and fetch. We commit the following to `.claude/settings.json`:

```json
{
  "permissions": {
    "allow": ["Bash(pnpm tsc --noEmit)"],
    "ask": ["Bash(git push *)"],
    "deny": ["Read(./.env)", "Read(./.env.local)", "Read(./secrets/**)"]
  }
}
```

The three `deny` entries stay in force in all permission modes, including auto and `bypassPermissions`, and that property is the reason the `.env` rule is written as one.

**Secret scanning.** A `PreToolUse` hook, which Claude Code runs before a tool call, scans commits for secrets. It carries `onFailure: "block"`, so a crash or timeout in the hook stops the action too. We accept a blocked commit during a scanner outage in exchange for not letting a commit through unscanned.

**Sandbox.** Developers on macOS, Linux or WSL2 run `/sandbox` in their session. This places an OS-level filesystem and network limit on Claude's shell commands, and it inherits our `Read` deny rules along with any `WebFetch(domain:...)` rules.

**Known limit.** The sandbox isn't a security boundary. Where we need to restrict what Claude Code itself can reach, we run it inside a container or virtual machine.